**When to call `app.downloadFile`**

`app.downloadFile`, the method in `@modelcontextprotocol/ext-apps` 1.1.2 or later that saves a file from an MCP App to the user's device, should run in response to a click on a control in the view, while the view is on screen. A view is one rendered instance of the app's UI in Claude. The call makes Claude open the **Download file** confirmation dialog, and tying it to a click means that the user expects the dialog. An export button's `click` listener is a natural place for the call.